**Technical interview: turning a Claude API prompt into a dollar figure (TypeScript)**

*Prompt to the candidate:* A travel planner built on `claude-opus-5-6` has assembled a conversation in `messages` and a system prompt in `system`. Print what the input should cost, without sending the message request.

*A strong answer* starts by counting tokens with the Claude API TypeScript SDK and then does the arithmetic locally:

```typescript
const countResponse = await client.messages.countTokens({
  model: "claude-opus-5-6",
  messages: messages,
  system: system,
});

const estimatedInputCost = countResponse.input_tokens * 0.000004; // $4/1M tokens
console.log(`Estimated input cost: $${estimatedInputCost.toFixed(4)}`);
```

*Follow-up 1: What does the counting call receive?* It gets three things: the model ID, the conversation and the system prompt.

*Follow-up 2: Where does `0.000004` come from?* Input to `claude-opus-5-6` costs $4 per 1M tokens on the Claude API. Dividing $4 by one million gives the dollar price of a single input token. The constant belongs to that model; for another model, the candidate should substitute that model's own price per input token.

*Follow-up 3: What is printed for 37,500 tokens?* The product is $0.15, and `toFixed(4)` formats it with four decimal places, so the line reads `Estimated input cost: $0.1500`.

*Follow-up 4: Is that the total for the request?* No. The general formula is `input_tokens` times the model's price per input token. It produces an estimate, and it leaves output out entirely. A candidate who presents the number as the final charge has missed both limits.